**I attached my plugin's tarball to a GitHub release and linked it over https as the npm `package`. Claude Code won't install it. Aren't tarball links allowed?**

Tarball links are allowed in general, but not on that host. An `npm` plugin source in a Claude Code marketplace accepts an `https` link to the package's tarball file, yet Claude Code refuses the link when it is on github.com, gist.github.com, gitlab.com, bitbucket.org, or git.sr.ht. A GitHub release download is refused like any other link on github.com.

One exception exists: a GitLab npm registry link under `gitlab.com/api/v4/` isn't refused by this rule. The check happens before anything is fetched, and the failure message names the value and the reason.